Shift-handover notes at a construction firm's IT desk end with a generated line: "Includes every Claude Enterprise settings change up to 09:00:02." The developer fills in the time from the response of the Compliance API Security posture endpoint, `GET /v1/compliance/organizations/{organization_id}/security_posture`, which carries this field:

```json
"evaluated_at": "2027-02-09T09:00:02.417305Z"
```

The timestamp is right, but the sentence promises too much. The endpoint evaluates every security control when it is called, and `evaluated_at` is the time of that call. It does not guarantee that recent edits are included, because a change from the last few minutes might not show. An administrator who changed a setting at 08:59 could still see the old value in this response.

An accurate line reads "Controls evaluated at 09:00:02; changes from the previous few minutes might be missing." The incoming shift can call the endpoint again later to check a recent edit.